In the default template of the pia-generation skill, from the privacy-legal plugin in Anthropic's claude-for-legal repository, the executive summary of a Privacy Impact Assessment is two sentences: what the feature is and whether it is okay. Beneath it sits an "Overall risk" line with four possible ratings, Low, Medium, High or Very high. The template marks that rating "Reviewer to set."